When you review which fast-speed Claude calls in a codebase must carry a beta header, sort them by API and by model. Agents in Managed Agents have no listed header requirement for fast mode, the faster inference configuration. Messages API calls to Claude Opus 5.5, Claude Opus 5.6, Claude Mythos 5.2 or Claude Fable 5.2 have none either. What remains is Messages API traffic to Claude Opus 5, a research preview, and those requests need `fast-mode-2026-02-01`.